In a cited response from the Claude API, `cited_text` holds the quoted passage that supports a claim, and it does not count toward your output tokens. This is the cost advantage of the citations feature over prompt-based quoting. If your current prompt asks Claude to output direct quotes, moving to citations might lower your costs. The saving is possible but not guaranteed, and enabling citations slightly increases input tokens.